**Checking why a deployment is paused with Terraform**

A Claude Managed Agents deployment whose `status` is `paused` comes with a reason, described by two read-only nested attributes named `error` and `manual`. With the beta Anthropic Terraform provider, the optional `status` filter of the `anthropic_beta_deployments` data source narrows the list to paused deployments:

```hcl
data "anthropic_beta_deployments" "paused" {
  status = "paused"
}
```

Each entry of `items` then holds the explanation in `items.paused_reason`, which would be null for a deployment with any other status.